# Threads and Summarize Compaction in the Claude API Beta Messages Endpoint: A Comparison

The beta Messages API (`POST /v1/messages`) defines two types that change how much conversation history a client sends on later requests. With one, the server holds the state. With the other, a signed block replaces earlier messages.

| | Thread | Summarize compaction |
|---|---|---|
| Type | `BetaMessageThreadParam` | `BetaSummarizeCompaction` |
| What it does | Holds conversation state on the server | Compacts the whole conversation |
| What comes back | A response whose shape is unchanged | A signed `compaction` block, alone |
| What a later request sends | Only the new turn's messages | The block, first in `messages`, in place of the messages it summarizes |

**Threads.** A Thread is server-held conversation state. `BetaMessageThreadParam` takes one of two forms, `BetaThreadCreateParams` or `BetaThreadContinueParams`. Sending `{"type": "create"}` asks the server to hold the conversation's state under the `id` of the response. Sending `{"type": "continue", "previous_message_id": ...}` resumes from an earlier response.

**Summarize compaction.** This type has no trigger and no pause flag. The presence of the parameter in a request causes the compaction, and nothing is sampled after the block is produced. A request that compacts therefore returns the `compaction` block without a further reply following it.

The practical difference lies in what the client carries forward. A Thread client points to a previous response through `previous_message_id` and adds the new turn. A compaction client keeps the signed block that the server returned and places it at the front of `messages` where the summarized messages used to be.